Cucumber Studio MCP is a server built on the Model Context Protocol (MCP) and listed among the plugins in the Claude marketplace. It integrates with the Cucumber Studio API so that large language models (LLMs) can reach Cucumber Studio's testing platform. The listing summarizes it as an "MCP server for Cucumber Studio API integration - access test scenarios, action words, and execution data".